**Organization settings that block a switch to `rbac_groups`**

Organization settings that are larger than 1 MiB, unreadable or invalid can stop a Claude Enterprise organization from moving its Claude Code managed settings to `rbac_groups` mode. With no group settings and no default in place, the switch needs to copy them into a new default, and a copy that fails gives a `400` with nothing changed. The way around it is to set the default settings first, so that no copy is needed, and then call the beta endpoint `POST /v1/organizations/claude_code/managed_settings/configuration`.